A long-running tabletop game master bot shrinks old sessions into a recap and deletes the originals right away. One evening the recap came back empty and a whole campaign's history vanished.

The bot uses Claude API compaction, which replaces earlier messages with a summary. Safeguards apply to the call that writes that summary, and they can decline it. When they do, `stop_reason` is `refusal` and no summary exists. No fallback runs for a declined summary, so another model won't step in to write one. With threshold compaction, the response includes a `compaction` block whose `content` is `null`.

The original messages should be kept in this case. The bot has to check `stop_reason` before deleting anything, and under threshold compaction it can't take the mere presence of a `compaction` block as proof that a summary was written.